A bookkeeping app asks Claude for a monthly expense spreadsheet. The request succeeds, yet the developer finds nothing new on the app's own server and considers asking Claude to paste the cells as text.

The spreadsheet exists elsewhere. When an Agent Skill such as Anthropic's pre-built `xlsx` skill runs on the Messages API, it executes through the code execution tool, and generated files (`.xlsx`, `.pptx` and so on) are written inside the execution container. The response carries a file ID for each generated file.

Retrieval goes through the Files API. Take the ID from the response and pass it to the download call, shown here with the Python SDK:

```python
client.files.download(file_id)
```

Over raw HTTP, the equivalent request is `GET /v1/files/{id}/content`. If one response produces several files, each has its own ID to download.